The Code with Claude session "Making agentic workflows trustworthy and verifiable with a custom DSL" described an agentic research assistant with three parts. One component outputs a plan, written in a custom Turing-incomplete programming language, which is the DSL (domain-specific language) of the title. A second component interprets that plan. The concrete tasks are executed by what the session description calls a "quiver of models", that is, a set of several models. Turing-incomplete means that the language cannot express every computation that a general-purpose language can.